A co-teacher joins a science class only for the investigation period and wants to compare what each of the three groups is doing side by side.

For a tiered activity phase, the science teacher plan in Anthropic's `k12-lesson-differentiation` skill prescribes a fixed layout. It opens with one sentence labeled "ALL STUDENTS" for the shared setup: same phenomenon, same materials. One `table` block follows, never three labeled paragraph stacks. The columns are Below (Group A), At (Group B) and Above (Group C).

There are two rows. "Students do" allows at most 25 words per cell, in fragments rather than sentences, and covers the task path and the scaffolds in play, plus the extension prompt in the Above cell. "Worksheet tasks" allows at most 40 words per cell and names the tasks printed on that tier's worksheet.